**Claude Managed Agents toolset**

Claude Managed Agents comes with a built-in toolset. Within a session, Claude uses those tools autonomously. The product also accepts custom tools, meaning tools that a developer defines, and it has its own Managed Agents way of adding them. Both points are specific to Claude Managed Agents on Claude Platform.